Fleet Management is a framework that Spotify introduced in 2022 for applying code changes across dozens, hundreds or thousands of repositories at once. It was the company's first major step toward large-scale, automated code changes, made possible by the standardization that Backstage, Spotify's internal developer portal, had established. When Anthropic published its case study on Spotify's use of the Claude Agent SDK, around half of Spotify's pull requests were being driven through Fleet Management.